Priya maintains the setup script that prepares laptops for new engineers. She wants it to register the places her team installs Claude Code plugins from, with nobody opening an interactive session, and to stop when a step fails.

Claude Code calls those places marketplaces, and it manages them with the `claude plugin marketplace <subcommand>` commands, which run from the shell. They add, list, refresh, and remove marketplaces through `add`, `list`, `update`, and `remove`. Their exit codes follow the same convention as the other plugin commands, `0` on success and `1` on failure, so her script can branch on the result:

```bash
claude plugin marketplace add your-org/your-marketplace --scope user || exit 1
```

One detail matters when she writes the flags: on the marketplace subcommands, `--scope` has no `-s` short form, so she spells it out in full.